Written between the client and the service, `WithRawResponse` makes the Anthropic C# SDK return the HTTP response of a Claude API call. The request itself is an ordinary `MessageCreateParams` with `Model`, `MaxTokens` and `Messages`. In the code below, the raw response is declared with `using var`, and calling `Deserialize()` on it afterwards produces the usual object.

```csharp
using Anthropic;
using Anthropic.Models.Messages;

AnthropicClient client = new();

using var response = await client.WithRawResponse.Messages.Create(new MessageCreateParams
{
    Model = "claude-opus-5-6",
    MaxTokens = 1024,
    Messages = [new UserMessageParam { Content = "Hello" }],
});
```